# How to Set Up a Scheduled Export with build-connector

A scheduled export is a file that a business system emails or drops on a schedule. The build-connector skill in Anthropic's Small Business plugin uses it to bring data to Claude under specific conditions.

**Check that it applies.** The tool must be absent from the Claude connector directory and absent from Zapier, and it must be able to email or drop a file on a schedule.

**Set it up in three steps.**

1. In the source system, configure the export to run daily and go to a specific address.
2. Watch that inbox for the file.
3. Parse the file and use it.

**Add a staleness check.** An export fails without noise. If the file stops coming, no error appears and the data simply grows old. The skill tells Claude to build in a check: once the gap since the last file exceeds the expected interval, say so loudly.

**Tell the owner about the delay.** The skill names latency as this path's main weakness. Anything that depends on same-hour data is beyond what a daily export can support, and Claude is to state that limit rather than leave the owner to find it.

**Know why the path is worth offering.** The skill calls the scheduled export underrated. It has no tokens to expire, no rate limits and no API changes, and for a once-daily need the skill says it is often strictly better than a live integration. The skill puts the principle this way: "A daily CSV that always works beats a live API that breaks quarterly." Its reasoning is that the owner's actual requirement is a correct morning brief, and the elegance of the integration is not part of that requirement.